The vendor-agreement-review skill in Anthropic's commercial-legal plugin sets out what to do when a memo's destination looks outside the privilege circle, the group within which legal protection holds. Claude is to flag the problem and offer (a) the privileged version for legal only, (b) a sanitized version for the broader channel, or (c) both. The skill also warns: "don't silently apply a privileged header and then help paste it somewhere the header won't protect it."